`agents.create()` and `agents.update()` in Claude Managed Agents both return a `version` in their response. That integer identifies the agent configuration to which a session can be pinned, and it should be stored alongside the `agent_id`. For an agent that already exists, `GET /v1/agents/{id}` reports the current latest version in `.version`.

The stored pair then fills the session's agent reference:

```
{type: "agent", id, version: N}
```